**Q: tres-wallets-upload works offline once the TRES Finance plugin is installed, right?**

No. The tres-wallets-upload skill, part of the TRES Finance plugin for Claude Code, needs the TRES Finance MCP server to be connected. Its frontmatter states the requirement:

```yaml
compatibility: "Requires TRES Finance MCP connected (https://ai.tres.finance/mcp)"
```

Several of the skill's steps depend on that connection. It fetches the list of valid platforms from the TRES MCP schema, checks for wallets that already exist in Tres, and creates wallets in a batch through the TRES MCP API. The server's address is https://ai.tres.finance/mcp.